The quick start of the `custom-connector` skill in Claude for Manufacturing has nine steps:

1. Identify the system precisely.
2. Scope the need.
3. Work the access ladder (the ranked ways of reaching a system) in order.
4. Report the finding and its tier before building anything.
5. Pick the tier, recording why and what was ruled out.
6. Handle credentials narrowly.
7. Build only what was scoped and map it onto the consolidated schema.
8. Test against real data.
9. Say how it will break.